**How to Log and Correct Entries in Levels from a Claude Chat**

Levels is a metabolic health service that holds glucose, food and lab data, and its connector for Claude can write to your Levels records as well as read them. A recorded entry in Levels is called a Log.

1. **Record a new meal.** Describe what you ate in the chat. Levels identifies the foods and the macros (macronutrients) from your description.
2. **Repeat an earlier meal.** If you ate the same thing before, ask to log that past meal again. It is logged item for item.
3. **Add entries other than food.** The connector accepts exercise, sleep, weight, water, mindful time, basal body temperature, menstrual flow and notes.
4. **Fix a mistake.** Any Log can be edited or deleted from Claude.
5. **Keep the rest of your records current.** You can answer check-ins, manage your saved foods and recipes, and add lab results.

The connector's marketplace listing names four tools that create records and four that delete them.

Creation tools:
- `create_custom_food`
- `create_food_log`
- `create_log`
- `create_recipe`

Deletion tools:
- `delete_check_in_answer`
- `delete_log`
- `delete_manual_lab_results`
- `delete_saved_food`

These steps apply to your own Levels data. You make each request in plain language in the chat.